**One service on Java 17, another on Java 21, both with blocking callbacks**

Two services call the Claude API asynchronously and block inside their callbacks, so each gives its client a custom executor through `completionExecutor`, a builder method in the latest Anthropic Java SDK. Their arguments differ, because virtual threads need Java 21 or later. The Java 21 service writes:

```java
.completionExecutor(Executors.newVirtualThreadPerTaskExecutor())
```

The Java 17 service, like any on a version before 21, writes:

```java
.completionExecutor(Executors.newCachedThreadPool())
```